**The stakeholder-summary skill in Anthropic's commercial-legal plugin**

Anthropic's claude-for-legal repository on GitHub contains a plugin for in-house commercial contracts work called commercial-legal, and one of its skills is stakeholder-summary. The skill starts from a contract review that is already complete and turns it into something a business stakeholder will actually read. The result is not a legal memo. It is a two-minute answer to the question "can I sign this and what do I need to know." The business owner who asked for the contract wants three things from it: whether they can sign, what the catch is, and what they need to do.

Several requests call for the skill. A user might say "summarize for the business", "write this up for [stakeholder]", "explain this to procurement" or "non-legal summary". It also applies whenever a review is finished and has to go to someone outside legal.

The summary has four parts and runs under 200 words in total. Its first paragraph gives the verdict and says what the agreement is, in business terms and plain English. A second paragraph covers the catch, meaning the thing that would surprise the stakeholder later if nobody told them now. A checklist of two or three items then lists what the stakeholder has to do, and a single closing line gives the approval timing.

These limits are enforced. Three checklist items is the maximum, on the skill's reasoning that a writer who wants a fourth has not made the first three tight enough. When the close seems to need a third paragraph, that material is folded into the checklist so that the close does not grow into another block. The skill treats anything past the word limit as detail the stakeholder does not need, because the review memo already holds it.